A developer at a veterinary scheduling company wants the data in one Claude workspace encrypted under a key that her own team creates and controls. She finds two similar setup procedures and can't tell which one applies to her.

The feature is customer-managed encryption keys (CMEK), and the Claude Console sidebar settles the choice. If the sidebar shows **Account managed by AWS**, her organization is on Claude Platform on AWS. In that case she creates an AWS KMS key in her own AWS account and attaches it to a workspace. If the sidebar doesn't show that label, she follows the separate procedure called "Set up CMEK with AWS KMS" instead. Checking the sidebar first tells her which steps to follow before she writes any key policy.